**Is there a way to tell from Claude Code telemetry whether a subagent was defined in someone's personal settings or in the project?**

Check `agent.source` on the `claude_code.subagent_completed` OpenTelemetry event, which Claude Code logs when a subagent finishes and returns its result. The attribute records where the agent's definition came from.

The value is `built-in` for a built-in agent and `plugin` for one that a plugin supplied. For a custom agent, it is the settings source that defined it, such as `userSettings` or `projectSettings`, and those two values answer your question. This helps when `agent_type` only reads `"custom"`, as it does for agents that aren't built in or from official-marketplace plugins unless `OTEL_LOG_TOOL_DETAILS=1` is set.